Before letting an AI assistant near quoting, a plant manager wants to know where her estimator keeps control, and whether anything could reach a customer unseen.

The `rfq-to-quote` skill in Anthropic's Claude for Manufacturing plugin has four approval gates. At Gate 1, step 4, the estimator sends the drafted questions, so no mail leaves on anyone's behalf. At Gate 2, step 5, the estimator confirms bid or no-bid. At Gate 3, step 8, the estimator confirms the design, so hours derive from what was confirmed rather than what was generated. At Gate 4, step 11, the estimator releases the quote. The skill says the count matters: someone who thinks there are three has lost the gate that stops an unconfirmed model pricing a job. Nothing reaches a customer without human release, and the generated model never reaches a customer at all.